# Design note: an automated video posting tool built on the Claude API

## Goal

The tool is a social media marketing application that creates videos and posts them automatically.

## Chosen pattern

The design uses a chaining workflow. Instead of handing Claude the entire job in one massive prompt, the application splits the job into smaller sequential subtasks, each building on the one before.

| Order | Step | Uses Claude |
|---|---|---|
| 1 | Find related trending topics on Twitter | No |
| 2 | Select the most interesting topic | Yes |
| 3 | Research the topic | Yes |
| 4 | Write a script for a short format video | Yes |
| 5 | Create the video with an AI avatar and text-to-speech | No |
| 6 | Post the video to social media | No |

## Why the steps run in sequence

These subtasks are non-parallelizable. Selection needs the list of trends, research needs a selected topic, the script needs the research, the video needs the script, and posting needs a finished video. Large tasks that divide into dependent pieces like these are the kind that chaining suits.

## Room for work outside the model

Because steps 2, 3 and 4 are separate requests, the application regains control after each one. At those points it can optionally do non-LLM processing, meaning work carried out without a language model. That makes the chain useful when an output has to be processed or validated before the next step uses it, for example when checking the selected topic before research begins. The processing is a choice for the developer, and a chain can also pass one output straight to the next step.